When some requests in a Claude message batch fail, a report listing each request's label beside its error type shows what went wrong. In the Anthropic C# SDK the type is two `Error` members deep, followed by `Type.Raw()`. The failed result holding that chain is obtained from a Message Batches result item when a true value comes back from `item.Result.TryPickErrored`.

```csharp
await foreach (var item in client.Messages.Batches.ResultsStreaming(batch.ID))
{
    if (item.Result.TryPickErrored(out var failed))
    {
        var errorType = failed.Error.Error.Type.Raw();
        Console.WriteLine($"{item.CustomID} failed with {errorType}");
    }
}
```